Before a web app tries to record a session to the cloud, two conditions need to be met, one at account level and one at user level. The Zoom account needs the cloud recording feature enabled, and the user needs recording privileges, typically held by a host or manager. These are the prerequisites that the Zoom plugin's guide (in Anthropic's knowledge-work-plugins repository) lists for cloud recording with the Zoom Video SDK for Web.